**Who gets to set up the analysis**

Tomás is a business analyst asked to study how the marketing team uses Claude. He is a regular member of his company's Claude organization, so he keeps emailing an Owner with the team, dates and questions he wants covered, then waits for her to set things up.

In smart reports, the Claude Enterprise feature for analyzing a team's Claude usage, the scope of a report is chosen by a Primary Owner, an Owner, an Admin, or someone with a custom role that has analytics view access. Scope means the team, time range, products, focus areas and custom questions. Tomás doesn't have to be an Admin to choose it himself, because a custom role with analytics view access also qualifies. Smart reports are off by default and must be turned on in the organization's settings first.